Editors at a recipe magazine keep receiving half-revised cookbook chapters from their Node.js publishing tool. The tool reads session events in a loop and exits on the first grading verdict that it sees.

Each chapter is an outcome in Claude Managed Agents (beta), where a grader scores every iteration against a rubric and emits `span.outcome_evaluation_end`. Gating the loop on that event alone is the bug: when the result is `needs_revision`, the session keeps running and the agent starts another iteration.

Outcomes leave the drain loop's idle-break condition unchanged. The JavaScript loop that reads the event stream should exit on this check:

```javascript
if (event.type === 'session.status_idle' && event.stop_reason?.type !== 'requires_action') {
  break;
}
```

The first half waits for the session to go idle. The second half keeps the loop alive when the session is idle only because it is waiting on the client.